A developer relations manager is preparing a talk about long-running jobs and server-pushed updates in the Model Context Protocol (MCP). He wants a slide that credits the people steering that work, with correct affiliations and GitHub handles.

The body responsible is the MCP Tasks and Events Working Group, which has four Leads, each serving an initial term. Clare Liguori of Amazon Web Services is @clareliguori on GitHub. Peter Alexander, for whom no organization is listed, is @poita. Luca Chang, also of Amazon Web Services, is @LucaButBoring. Caitie McCaffrey of Microsoft is @CaitieM20. All four hold the same role, Lead, so the slide should show them as equals and leave Peter Alexander's affiliation blank. If the speaker wants to match names to topics, @LucaButBoring champions Tasks stabilization and core protocol promotion, and @poita champions SEP-3415: Events Extension.